**Step-Up Authorization Flow in a Claude connector**

The Step-Up Authorization Flow, from the MCP specification, lets an MCP server ask Claude to re-authorize a signed-in user whose token lacks a scope (an OAuth permission) that a tool needs, instead of failing the call. The gate in the server's HTTP handler returns `403 Forbidden` with a `WWW-Authenticate` challenge naming the scopes:

```http
HTTP/1.1 403 Forbidden
WWW-Authenticate: Bearer error="insufficient_scope", scope="orders:write"
```

Claude prompts the user to re-authorize. If the user consents, Claude retries the same tool call with the new token. Any other `403` surfaces as a terminal error.